A hobbyist named Tomás has finished his first Claude Code plugin and wonders what happens between launching Claude Code and seeing his new command become available. The plugin-structure skill in Anthropic's plugin-dev plugin answers this in its `component-patterns.md` reference, which calls the process the discovery phase. When Claude Code starts, it goes through five steps:

1. It scans the enabled plugins and reads `.claude-plugin/plugin.json`, the manifest, for each one.
2. It discovers components by looking in default paths and custom paths.
3. It parses definitions by reading YAML frontmatter and configurations.
4. It registers the components, which makes them available to Claude Code.
5. It initializes by starting MCP servers and registering hooks.

For Tomás, the order shows what his command depends on: the plugin must be enabled, the file must sit in a path that is searched, and its definition is parsed before registration.